query-atlas, a component of the Timebase Atlas plugin on the Claude marketplace, answers questions about a compiled Timebase Atlas domain. It writes queries in Cypher and runs them with `ExecuteCypherQuery`. The listing's examples of what it can answer include what exists in the domain, what is connected to what, and upstream and downstream impact traces.